A front-end developer reviewing a teammate's team-directory card finds numeric font weights scattered across the stylesheet, with names, roles, and buttons all slightly different. She wants named values that match the Claude interface around the card.

The card is an MCP App, an interactive interface inside a Claude conversation, so the host client supplies weight tokens as CSS custom properties. There are four: `font-weight-normal` is 400, `font-weight-medium` is 500, `font-weight-semibold` is 600, and `font-weight-bold` is 700.

```css
.role {
  font-weight: var(--font-weight-normal);
}

.button {
  font-weight: var(--font-weight-semibold);
}
```

Having four tokens does not mean using all four. The typography guidance for MCP Apps is to stick to two weights, regular and emphasized, which creates clear hierarchy without visual noise. The reviewer can therefore replace the scattered numbers with two tokens, for example `font-weight-normal` for ordinary text and `font-weight-semibold` for names and buttons.